**Will `ignore_changes` protect the instructions already stored on a Claude Tag workspace when I first bring it under Terraform?**

Not on that first apply. `ignore_changes` has no effect there, so the Anthropic Terraform provider still clears a setting you leave out. Import the workspace or channel first to see and keep its stored values.

After that, `ignore_changes` is how you keep edits made in claude.ai or Slack to a given setting. Add the setting in the resource's `lifecycle` block:

```hcl
lifecycle {
  ignore_changes = [settings.instructions]
}
```

Without it, the next apply reverts outside changes to `instructions`. The Claude Tag API is in beta and serves Claude Enterprise organizations only.